**`array_find(...) ?? throw` when reading Claude's reply in PHP**

`array_find()` paired with `?? throw` selects the text block from a Claude response and raises an exception when there is none. The pattern suits structured outputs with a raw schema, where Claude's schema-conforming JSON arrives as text in a content block. The callback tests each block with `instanceof \Anthropic\Messages\TextBlock`.

```php
$textBlock = array_find($message->content, static fn ($block): bool => $block instanceof \Anthropic\Messages\TextBlock)
    ?? throw new \RuntimeException('Expected a text block in the response.');
$contact = json_decode($textBlock->text, associative: true);
var_dump($contact);
```

`$message` is the value returned by `$client->messages->create()` in the Claude PHP SDK. Passing `associative: true` makes `json_decode()` return an array.